A legal operations manager at a logistics company keeps fielding the same question from sales staff: once a draft has been checked, whose desk does it go to next?

The `/review-contract` skill in Anthropic's Legal Productivity Plugin addresses this when a Contract Lifecycle Management (CLM) system is connected via MCP. In that setup, the skill directs Claude to do three things. It recommends the approval workflow that fits the contract's type and its level of risk. It suggests the correct routing path, with standard approval, senior counsel and outside counsel given as examples. It also notes any approvals that are required because of the contract's value or its risk flags.

These are recommendations and notes for the manager to act on. Without a connected CLM, the skill has Claude skip the step entirely.